**Q: One of my Claude Code background sessions has a worktree folder that isn't part of any git repo. Can I delete the session, and will my files survive?**

Deleting became possible in Claude Code v2.1.216; every attempt before that release was refused. A directory that was already gone cleared immediately.

For a directory that still held files, the result depended on how you deleted. The double-press of `Ctrl+X` in agent view (the research-preview `claude agents` screen) removed the directory along with its files, running your `WorktreeRemove` hook if a hook had created the directory. The exception was a directory that another session's records also named, which the double-press left alone. The `claude rm` command was more conservative and kept such a directory whenever files remained in it.